`IMeetingVideoController` is the video controller of the Zoom Meeting SDK. According to the Windows Meeting SDK guide `video-advanced.md`, part of the partner-built Zoom plugin in the anthropics/knowledge-work-plugins repository, it provides three "Level 3" sub-helpers for advanced video operations. `IMeetingCameraHelper` is cross-platform and handles remote PTZ (Pan-Tilt-Zoom) camera control. `ISetVideoOrderHelper` is Windows-only and batch-sets the video order in gallery view. `ICameraController` is also Windows-only and controls the local camera device.

| Helper | Platform | Purpose |
|---|---|---|
| `IMeetingCameraHelper` | Cross-platform | Remote PTZ camera control |
| `ISetVideoOrderHelper` | Windows-only | Batch set video order in gallery |
| `ICameraController` | Windows-only | Control local camera device |